Existing infrastructure on Amazon Web Services (AWS) shaped the model choice at Braintrust, an AI-powered recruiting platform. Deployment was easy in the team's experience, with AWS tools such as CloudWatch handling monitoring and troubleshooting. Since the overall tech stack sat in AWS, Head of AI and Data Emma Teng counted it "a great advantage" that Claude models were reachable through Amazon Bedrock, Anthropic's case study reports.